At home, Lukas signs in to Claude Code with `/login` on his Max plan and a server's instruction packs show up when he types `/`. At work, on the company's Team plan, the same server shows none. He has re-added it twice with no change.

The difference comes from MCP skill availability by plan. MCP skills are skills supplied by a Model Context Protocol server. With `/login` on a Pro, Max, or Ultra plan, they are on. With `/login` on a Team or Enterprise plan, they are off until the organization turns them on, so Lukas needs to ask his organization.

The default changes on January 21, 2027, when MCP skills turn on by default for Team and Enterprise plans. It stays off for organizations with a compliance setting such as HIPAA, zero data retention, or customer-managed encryption keys.